The Sazabi connector for Claude exposes two tools, named `execute` and `search`. Both appear under "Tools" on Sazabi's page in the Claude marketplace. Sazabi is an AI-native observability and security platform, and the connector that carries these two tools lets Claude work directly with a user's production data, such as logs, open issues and incidents.